If a setup checklist for the Enterprise Frontier Safeguards (EFS) beta lists custom roles and grants to Anthropic's accounts next to a bucket and an encryption key, all created in the customer's cloud account, the grants are the part that opens the bucket to Anthropic and the key is the part that encrypts it. That checklist describes customer-owned storage on Google Cloud Storage. The Amazon S3 version uses a bucket, a key, and roles.